**`--reuse-values` and the MCP Tunnels chart**

Helm's `--reuse-values` flag should not be relied on when upgrading MCP Tunnels (private beta). Helm deep-merges map fields, so an attempt to delete a route, an entry under `gateway.config.routes` that maps a subdomain prefix to an upstream MCP server URL, fails silently when the flag is used. Keep a complete values file instead and pass it with `-f values.yaml` on each `helm upgrade`.